Someone selecting a fully supported (Active) Claude Sonnet model on an Anthropic-operated platform might want one whose tentative retirement date lies beyond June 2027. Two of the four Active Sonnet models do not meet that test: retirement is not sooner than February 17, 2027 for `claude-sonnet-4-6` and not sooner than June 30, 2027 for `claude-sonnet-5`. The other two do, with not sooner than September 28, 2027 listed for `claude-sonnet-5-5` and not sooner than December 21, 2027 listed for `claude-sonnet-5-6`. Dates on partner-operated platforms can differ.